**Q: I'm building an internal tool that hands out phone numbers to new hires and changes their calling plans in Zoom Phone. Which classic OAuth scope covers that for everyone on the account?**

A: Look at `phone:write:admin`. The classic OAuth scopes reference in the oauth skill of the Zoom plugin (`partner-built/zoom-plugin` in `anthropics/knowledge-work-plugins`) describes it as "View and manage all users' phone information." Its associated APIs include Assign a phone number to a user, Update user's calling plan and Update a user's profile settings. For bulk changes, it lists Update multiple users' properties in batch. The same scope also carries Post SMS message, Upload fax file and Delete a user's call history, so it reaches well beyond number assignment.